Permission policies such as `always_allow`, `always_ask` and `auto` play no part when a Claude Managed Agents agent names a tool outside the set enabled for its session. The server refuses the call directly and evaluates no policy. On the resulting tool-use event, `evaluated_permission` (the outcome of the permission check) is `"deny"`, and the `evaluation` object is absent. A handler for denied calls therefore cannot count on finding `evaluation.type` or a nested `reason_code`.